An insurance-quote startup buys its model access through Amazon Bedrock. A Go developer who is adding Claude-written policy summaries has seen two different setup styles in teammates' code and can't tell which is right.

Both can be correct, since the choice follows the Bedrock endpoint. The Anthropic Go SDK covers the two endpoints with one import:

```go
import "github.com/anthropics/anthropic-sdk-go/v2/bedrock"
```

For the `bedrock-mantle` endpoint, the function to use is `bedrock.NewMantleClient`, which streams over SSE (server-sent events). For the `bedrock-runtime` endpoint and its `InvokeModel` API, there are two alternatives:

```go
bedrock.WithLoadDefaultConfig(ctx)
bedrock.WithConfig(cfg)
```

The first takes a context, and the second takes a configuration value. The developer should confirm which endpoint the startup's service targets and then pick from the matching group.